**Capping how long a Claude Desktop gateway sign-in lasts**

Enforcing a maximum age for a Claude Desktop single sign-on session with an LLM gateway is a job for your identity provider. Configure a limit there that covers refresh tokens and is measured from sign-in time. Claude Desktop can then warn people in advance with a banner asking them to re-authenticate. To get the banner, convert the provider's limit to seconds and set `inferenceSessionLifetimeSec` to that number. Don't treat this key as enforcement, since Claude Desktop reads it only for the banner's timing and leaves users signed in after it elapses.